**knock-product-messaging-strategy**

knock-product-messaging-strategy is a skill in the Knock plugin for Claude, which provides skills and MCP tools for building notifications with Knock. The skill is for designing a cross-channel product messaging system that drives activation, engagement and retention while controlling fatigue. The uses named in the plugin's claude.com marketplace listing include planning lifecycle messaging and auditing notification strategy.